**Zoom Windows Meeting SDK: how to get notified when breakout room data changes?**

Implement `IBODataEvent` and register your listener with `SetEvent` on the `IBOData` object, the Data role interface. The listener has three callbacks. `onBOInfoUpdated(const zchar_t* strBOID)` covers one room's info and passes that room's ID, `OnBOListInfoUpdated()` covers the room list, and `onUnAssignedUserUpdated()` covers the list of unassigned users. Watch the spelling: `OnBOListInfoUpdated` starts with a capital O, while the other two start in lowercase.

```cpp
class BODataEventListener : public IBODataEvent {
public:
    void onBOInfoUpdated(const zchar_t* strBOID) override {
        std::cout << "[BO] Room info updated: " << strBOID << std::endl;
    }
    void OnBOListInfoUpdated() override {
        std::cout << "[BO] Room list updated" << std::endl;
    }
    void onUnAssignedUserUpdated() override {
        std::cout << "[BO] Unassigned user list updated" << std::endl;
    }
};

// Register: data->SetEvent(new BODataEventListener());
```